Agent Proxy, in Claude Tag's federated agent access, handles requests that a cloud connection covers: it swaps in the connection's credential and rewrites some paths (current behavior, may change). One rewrite affects object names in S3 and Cloud Storage. In a request's path, both `reports//may.csv` and `reports/./may.csv` become `reports/may.csv`. The request that reaches the cloud can therefore read, overwrite, or delete `reports/may.csv` rather than the object Claude named. Avoid repeated slashes in the names of objects that Claude works with.